**Q: Can the Claude API tell me how many of my workers are actively asking for work in an environment? I figured it would count them automatically from the poll traffic.**

It can count them, but your poll requests have to cooperate. The beta endpoint `GET /v1/environments/{environment_id}/work/stats` returns a `BetaSelfHostedWorkQueueStats` object whose `workers_polling` field gives the number of workers that polled for work within the last 30 seconds. This figure requires that `worker_id` be sent with the poll requests, so check that your workers include it.

Two details matter when reading the value. The window is 30 seconds, so a worker whose most recent poll is older than that is outside the count. The field's type is a number or null, so your code needs to accept null.